**Q: For Claude Desktop's Workforce Identity setup, I paste the full `.well-known` discovery URL as the issuer, correct?**

Leave that suffix off. In Claude Desktop on 3P (third-party inference) with Google Cloud's Agent Platform, formerly Vertex AI, the `issuer` attribute of `inferenceVertexWorkforceOidc` is an HTTPS issuer with OpenID Connect (OIDC) discovery. Enter your identity provider's discovery URL without `/.well-known/openid-configuration`. Check the discovery document too: if its `issuer` value ends with a slash, end yours with a slash.

You can also skip `issuer` and set both `authorizationUrl` and `tokenUrl`. These are the HTTPS authorization and token endpoints, and the app uses them together when no issuer is set.